# How to Send and Show Video in a Windows Zoom Video SDK Session

These steps follow the video-sdk skill in the partner-built Zoom plugin from Anthropic's knowledge-work-plugins repository. They cover the Windows (C++) Zoom Video SDK, where `sdk` is the root object and events reach the app through its delegate, a class implementing `IZoomVideoSDKDelegate`.

**1. Pump Windows messages after joining.** Delegate callbacks never fire without a message pump, so a bare `while (true) { Sleep(100); }` after the join call is wrong. Process the queue, sleep briefly and repeat until done.

```cpp
sdk->joinSession(context);
while (!done) {
    MSG msg;
    while (PeekMessage(&msg, NULL, 0, 0, PM_REMOVE)) {
        TranslateMessage(&msg);
        DispatchMessage(&msg);
    }
    Sleep(10);
}
```

**2. Control video with the helper.** Calling `sdk->getVideoHelper()` returns the `IZoomVideoSDKVideoHelper` singleton, the one instance for video. It provides `startVideo()`, `stopVideo()` and `switchCamera(deviceId)`.

**3. Leave `onUserJoin` free of video subscriptions.** A user who has just joined does not have video ready, and calling `subscribeWithView` on that user's canvas at this point produces an error.

**4. Subscribe when the video status changes.** Video events are delivered to `onUserVideoStatusChanged`. For each user, confirm that `isOn` is true, then subscribe through the user's video canvas with a window handle, aspect and resolution.

```cpp
void onUserVideoStatusChanged(IZoomVideoSDKVideoHelper* helper,
                              IVideoSDKVector<IZoomVideoSDKUser*>* userList) override {
    for (int i = 0; i < userList->GetCount(); i++) {
        IZoomVideoSDKUser* user = userList->GetItem(i);
        if (user->GetVideoPipe()->getVideoStatus().isOn) {
            user->GetVideoCanvas()->subscribeWithView(hwnd, aspect, resolution);
        }
    }
}
```